A technical writer edits her team's docs on a remote machine through an SSH session in Claude Desktop. The wiki MCP server from her `claude_desktop_config.json` doesn't start there. She enters `/mcp` in the prompt box, selects the server in the **MCP servers** dialog, and reads `Needs a browser sign-in on <host>.` She only ever reaches that machine through a terminal and assumes she is stuck.

The sign-in is split across the two computers. She gets the server's sign-in link from a terminal on the remote machine, then opens that link in a browser on her own computer.

For a Linux remote machine and a server entry that runs `mcp-remote` without an `env` block, running the server's command on the remote machine prints the link under `Please authorize this client by visiting:`.